Three near-identical handlers for empty answers live in a sports-commentary generator: one for each Google Cloud option and one for Microsoft Foundry (hosted on Anthropic). The developer would like to merge them but fears the covered models differ.

They don't. The handlers deal with classifier refusals, where a safety classifier declines a request and the response has `stop_reason` set to `refusal` with HTTP status 200. Claude Models on Google Cloud (Anthropic managed) and Claude Models on Google Cloud (Google managed) both list these refusals for the Messages API, status Available, on the same twelve models: Claude Fable 5.2, 5.1 and 5, Claude Mythos 5.2, 5.1 and 5, Claude Opus 5.6, 5.5 and 5, Claude Sonnet 5.6 and 5.5, and Claude Haiku 5.5. Microsoft Foundry (hosted on Anthropic) has that identical list.

One shared model list therefore serves all three, with `stop_reason` checked before the content is read.